Priya looks after the Macs at a physical therapy group that is preparing Cowork (local mode) for the HIPAA configuration on Claude Enterprise. She has her device management console open and needs to know where the desktop app's settings go and how to type the values.

On macOS, a Claude Desktop policy is delivered as a configuration profile for the `com.anthropic.claudefordesktop` preference domain. Anthropic's sample for HIPAA-ready organizations adds four keys and writes every value as a string, including `false` and `[]`:

```xml
<key>forceLoginOrgUUID</key>
<string>xxxxxxxx-xxxx-xxxx-xxxx-xxxxxxxxxxxx</string>
<key>isLocalDevMcpEnabled</key>
<string>false</string>
<key>isDesktopExtensionEnabled</key>
<string>false</string>
<key>otlpContentCapture</key>
<string>[]</string>
```

She replaces the placeholder with her organization ID, which an Owner can copy from claude.ai admin settings. The sample is a starting point, and her organization decides whether it meets its needs.